**Worked example: replacing a stolen phone used with Claude Code Remote Control**

Priya is on a Max plan and uses Remote Control, the feature that connects the Claude mobile app to a Claude Code session running on her laptop. She had turned on **Require trusted devices**, so her phone was an enrolled device. The phone was stolen, and she has bought an Android replacement.

She deals with the stolen phone first. At claude.ai/settings/account she selects **Log out of all devices** and signs back in. The old phone still appears in the **Trusted devices** section, so she removes it.

Next she restores push notifications. Feature-flag fetching has to stay on in Claude Code for this. She installs the Claude app for Android and signs in with the same account and organization that she uses for Claude Code in the terminal. When the operating system asks for notification permission, she accepts. In the terminal she runs `/config` and confirms that the push options are enabled.

`/config` shows **No mobile registered**. Priya opens the Claude app on the new phone, which lets it refresh its push token. The warning goes away the next time Remote Control connects.

Her first pushes arrive late. Aggressive battery optimization on Android can delay delivery, so she exempts the Claude app from battery optimization in system settings. Had she bought an iPhone, the suspects would have been Focus modes and notification summaries, which can suppress or delay pushes, and she would have checked **Settings > Notifications > Claude**.